# How to keep held sessions when retiring `sessionRetentionHold` in Claude Desktop

Retention periods in Claude Desktop's managed configuration delete idle sessions, and the `sessionRetentionHold` key kept such sessions from deletion. Release v4.16336.0 (2026-11-03) deprecated the key. That release and later ones ignore it from 12:00 PM PT on December 17, 2026, and the retention periods then permanently delete the idle sessions that it kept. Nothing in the app warns users.

To keep those sessions, work in this order:

1. Set all three retention periods to 3650 days in the configuration that sets them. If you use a configuration server or the Enterprise Admin Console, make the change there and not in the device profile.
2. Set the same 3650 days in each per-group policy that sets one of the periods.
3. Wait until devices have the new periods.
4. Remove `sessionRetentionHold`.

Set the periods before you rebuild any device profile from the new policy templates. The key was taken out of the templates and the configuration reference, so a rebuilt profile drops it.

While you edit the periods, compare `chatSessionRetentionDays` with `coworkSessionRetentionDays`. The same release made a breaking change to `desktopHome`: at launches after 12:00 PM PT on November 10, 2026, an unset `desktopHome` reads as `standard` even where `chatSessionRetentionDays` is set. New conversations that are Cowork tasks follow `coworkSessionRetentionDays`, and the chat period does not delete them. Set both keys. Where their values differ, administrators see a configuration warning.